Which credential a back end presents depends on the job in Claude Platform OAuth linked billing (beta). Reading usage calls for an Admin API credential. Unlinking through `auth.claude.com` calls for the app's client authentication, a client assertion in JWT form made for the app's **Expected audience**. Checking whether a customer is linked, or using the unlink endpoint, calls for the operator service account's Workload Identity Federation access token, issued by a federation rule with the default scope, `workspace:developer`.